An id that the session has no record of is dropped from a UI component and reported in the reference shopping and merchant agents of anthropics/commerce-agents. The products, orders, metrics or changes that a component shows are joined from provenance records kept on the session state, and the component itself is validated. This work is split between the `enrichment.py` file of each role and `run_presentation`, which is in `commerce_common/presentation.py`.